Bullets in tear sheets produced by the S&P Global plugin come in two indent styles. A 360 DXA left indent with a 180 hanging indent marks "synthesis" bullets, which apply when no style is given; a plain 180 DXA left indent with nothing hanging marks "informational" bullets. In either case an item is one paragraph opened by a "•" text run, at size 18, followed by spacing of 60. The tear-sheet skill's `createBulletList(items, style)` generates them.

```javascript
new TextRun({ text: "•  ", font: FONT, size: 18 }),
new TextRun({ text: item, font: FONT, size: 18 }),
```